A later sign-in by a user who already has a sign-in connection (the lasting app-to-account link in the Sign in with Claude beta) has two possible effects, for sign-ins that ask only for sign-in scopes. With offline access, the approval that lets the app keep its access, the connection keeps its ID and takes the new scopes. That sign-in ends the earlier tokens, so the app should store only the user's newest refresh token. Without offline access, neither the connection nor its tokens change.